**The workspace ID requirement in the Google Cloud SDK clients**

The workspace ID, set through `ANTHROPIC_GOOGLE_CLOUD_WORKSPACE_ID`, identifies the workspace for calls to Claude Models on Google Cloud (Anthropic managed), and its value begins with `wrkspc_`. A beta SDK client needs either this ID or a base URL in `ANTHROPIC_GOOGLE_CLOUD_BASE_URL`; lacking both, it raises an error. The Claude Console lists the ID under Settings > Workspaces. Developers who can't open the Console have to get it from someone who can.